**Q: Our CI job shares an environment with other Bedrock tooling that sets `AWS_BEARER_TOKEN_BEDROCK`. My AWS credentials are valid as well, so the Anthropic Terraform provider will simply ignore the extra variable, right?**

It won't. With `platform = "bedrock"`, the provider stops whenever `AWS_BEARER_TOKEN_BEDROCK` is set, because that variable carries an Amazon Bedrock API key and Claude Managed Agents doesn't accept that kind of key.

Remove the variable for the step that runs Terraform:

```bash
unset AWS_BEARER_TOKEN_BEDROCK
terraform apply
```

With it gone, the provider signs its requests with AWS credentials, drawn from the default AWS credential provider chain or from the profile named in `aws_profile`. Those credentials must belong to the account in `aws_account_id`, or the provider stops for that reason instead.